Sharing a Claude skill (a set of specialized knowledge and workflows that extends Claude) with a group is possible only on Enterprise plans, and it is not active until someone enables it. An Enterprise member who expects to share a skill with a group may find that nobody has changed the default, which is off. An owner of the organization makes that change under Organization settings > Skills, using the toggle for sharing with groups.